Five minutes is all the time a Zoom app has to swap a code for a token, so the exchange should happen right away and the code should never be cached for later. The code in question is the OAuth authorization code. This limit and the advice that follows from it are listed among the key learnings of the zoom-oauth skill, part of the partner-built Zoom plugin for Claude in the anthropics/knowledge-work-plugins GitHub repository.